Measuring whether an on-call setup with Claude improves over time depends on one weekly report that is always present and never toned down. That report compares this week's incidents and pages with last week's, divides them into business-hours and off-hours, counts false pages, gives the share of diagnoses acted on without a recorded verification step (the rubber-stamp fraction), and states the trend direction. In Anthropic's On-Call Kit, the `handoff` skill makes it a required part of the weekly handoff message, refers readers to `eval/replay.md`, and labels it "On-call health".